# The Regulatory Legal plugin in Claude Cowork

Regulatory analysis in Claude Cowork answers three questions about a new rule: what changed, which provisions apply to the company, and what has to be done by when. Claude reads the regulation against the company's product descriptions and current policies, then drafts a compliance brief, also called an applicability brief, with the answers.

The Regulatory Legal plugin supplies a ready-made starting point for this work. It is one of twelve practice-area plugins for legal teams. The plugin watches regulatory feeds, diffs new rules against the team's policy library, keeps track of comment deadlines and open gaps, and writes the digest that the team reads on Monday morning.

Three of the regulatory-change skills that ship with it cover distinct jobs:

| Skill | Job |
|---|---|
| `/cold-start-interview` | Builds the watchlist, indexes the policy library and learns the user's materiality threshold |
| `/reg-feed-watcher` | Checks regulatory feeds now and reports what is new since the last check |
| `/policy-diff` | Diffs one specific regulatory change against the indexed policy library |

The skills share groundwork. The materiality threshold is the user's bar for what deserves attention. The cold-start interview learns it so that monitoring surfaces signal instead of noise, and `/reg-feed-watcher` filters its report by that threshold. The indexed policy library is what `/policy-diff` compares a rule against when it pulls out which policies the rule touches and where the gaps are.

The two recurring skills therefore differ in scope. `/reg-feed-watcher` looks outward at feeds for anything new, while `/policy-diff` takes a single change and measures it against existing policies.